At a logistics firm, Hannah's upgraded client talks to both new servers and some that were never updated. Tool replies from the older ones lack the field that labels the kind of result, and her client throws them away as malformed.

That field is `resultType` on a `CallToolResult`, the result of a `tools/call` request in the Model Context Protocol (MCP). It tells the client how to parse the result object. Servers implementing protocol version 2026-07-28 MUST include it, for example as `"resultType": "complete"`.

Servers on earlier protocol versions do not send it. For backward compatibility, a client that receives a result from such a server MUST treat the absent field as `"complete"`. Hannah's fix is to default a missing `resultType` to `"complete"` for those older servers instead of discarding the reply. Any 2026-07-28 server her firm writes must still send the field.